# Reading the Cargo.toml of a Rust MCP server

A Model Context Protocol (MCP) server in Rust is built on `rmcp`, the crate that provides the MCP SDK for that language. The crate has features for server implementation, procedural macros and stdio transport, and a project switches them on in its manifest. Here is the complete `Cargo.toml` of the MCP weather server, which runs over standard input and output:

```toml
[package]
name = "weather"
version = "0.1.0"
edition = "2024"

[dependencies]
rmcp = { version = "3.4", features = ["server", "macros", "transport-io"] }
tokio = { version = "1.53", features = ["full"] }
reqwest = { version = "0.13", features = ["json"] }
serde = { version = "1.0", features = ["derive"] }
serde_json = "1.0"
anyhow = "1.0"
```

The `rmcp` line asks for version 3.4 with three features, which line up with the three capabilities above: `server` for the server implementation, `macros` for the procedural macros, and `transport-io` for the stdio transport.

Five more crates accompany the SDK. Three of them enable a feature: `tokio` 1.53 takes `full`, `reqwest` 0.13 takes `json`, and `serde` 1.0 takes `derive`. The other two, `serde_json` and `anyhow`, are listed as plain `"1.0"` with no features. The package itself uses the 2024 edition.

One requirement is not visible in this file. The `rmcp` crate declares Rust 1.88 as its minimum version, so the compiler must be 1.88 or newer. Cargo, the other system requirement, is included when Rust is installed.